A long-haul truck driver spends weeks away from home. He wants to send his father one present for his retirement, and he would also like something to reach his daughter at college more than once, without arranging each delivery from the road. He also wants to look over what he is buying before he pays.

The Gift Finder by Supraise plugin, listed in the Claude marketplace, covers both cases. Its listing gives two ways to send a gift: "send it once or set up a recurring surprise." The retirement present fits the one-time option, and the gifts for his daughter fit the recurring one. He would first describe each person and his budget to get real products from major retailers. The review and the payment happen on Supraise. As the listing puts it, "You review and pay on Supraise."